**Example `resources/read` request in MCP 2026-07-28**

`resources/read` is the Model Context Protocol (MCP) method a client calls to read a specific resource URI. In this 2026-07-28 request, `params` holds the `uri` and a `_meta` object, and `_meta` carries the protocol version, client info and client capabilities.

```json
{
  "jsonrpc": "2.0",
  "id": "read-resource-example",
  "method": "resources/read",
  "params": {
    "_meta": {
      "io.modelcontextprotocol/protocolVersion": "2026-07-28",
      "io.modelcontextprotocol/clientInfo": {
        "name": "ExampleClient",
        "version": "1.0.0"
      },
      "io.modelcontextprotocol/clientCapabilities": {}
    },
    "uri": "file:///project/src/main.rs"
  }
}
```